Requests to `/v1/messages`, the Messages API endpoint, are where streaming Claude's tool input without server-side buffering is eligible for HIPAA readiness and for zero data retention. The second of those comes with restrictions for Covered Models. No other endpoint is listed as applicable for these two statuses of the feature, which is named fine-grained tool streaming.